**If I filter my binder shortlist with a second predictor each round, I assume that predictor still counts as independent confirmation at the end. Does binder-gauntlet see it that way?**

It doesn't. The binder-gauntlet skill's independence principle is that a check only adds evidence if the design loop did not optimise against it, so it prefers predictors, seeds and physics terms outside the design objective. A predictor you select on joins your objective. To manage that trade-off, the skill says to state the consensus rule (check A4) before the first round and to hold at least one predictor or protocol back for the final pass. Topic 1 of the validation dossier should then say which checks steered selection and which stayed independent.